An archiving job at a robotics company copies Claude session data in small pieces and pauses over weekends. On Monday its saved position for message history no longer works, and its list of sessions has gaps.

Both symptoms come from how the Compliance API's local session endpoints treat `page` tokens. A walk is one pass through the pages. On the local session messages endpoint, a walk's tokens expire 24 hours after its first page. The job must finish or resume inside that window, or else restart without the `page` parameter.

The local session list fails more quietly. It still accepts an older `page` token, but re-evaluates it against the current retention boundary and can skip sessions. List walks should therefore also complete within 24 hours.